Connecting to heavy enterprise PLM software can grow into a separate engagement unless the scope is kept tight. That warning applies to Windchill and Teamcenter, both Tier 3 or 4 on the access ladder; access across PLM generally, which also includes Arena and the on-prem Autodesk Vault, is far from uniform. Quality software is more predictable: IQS, Greenlight Guru, MasterControl and ETQ mostly speak REST, the last two being listed at Tier 3. The guidance comes from the known-systems reference used by the `custom-connector` skill in Claude for Manufacturing.